Which entry do you put in a request so that Claude can pause for a test run that takes minutes? On the Messages API, with async tools and a model from Claude Opus 4.8 on, it goes in `tools` next to your custom tools. You don't pick its name or type, since both are constants. The smallest valid form omits the optional `max_wait_seconds` limit:

```json
{ "type": "wait_20261101", "name": "wait" }
```

This entry is the wait tool, always named `wait` and always of type `wait_20261101`.